Model switches between Claude Haiku 4.5 and Claude Haiku 5.5 treat reasoning differently depending on direction. Reasoning travels in thinking blocks, a type of content block in Messages API conversations.

| Switch | Result |
|---|---|
| Claude Haiku 4.5 to Claude Haiku 5.5 | The conversation's reasoning is kept. |
| Claude Haiku 5.5 to Claude Haiku 4.5 | The API drops Claude Haiku 5.5's thinking blocks without an error. |

The drop occurs because Claude Haiku 4.5 can't read thinking blocks that Claude Haiku 5.5 wrote.